**Am I right that tax returns count among the documents in the estate review line of the Claude for Financial Advisors prep doc?**

Yes. In the template for the `/pre-meeting` skill, the checklist item "Beneficiary & estate doc review" lists the documents uploaded in the period, and tax returns are explicitly included. The list is given as the estate platform reports it. The template line reads:

```
- [ ] Beneficiary & estate doc review: [documents uploaded in this period, tax returns included, per the estate platform]
```

The scope is the period that the review covers, so the item is about documents uploaded during that time.